`/code-review ultra`, which starts Claude Code's deeper cloud review called ultrareview, reads the text after it in two ways. A single word is taken as a base branch or a PR number, so `/code-review ultra develop` compares against `develop`. Longer text that names no branch or PR becomes a note attached to the review:

```text
/code-review ultra check my auth changes
```

This command reviews your current branch, and Claude relates the findings to the note. Ultrareview requires authentication with a claude.ai account, among other requirements.